**Enterprise Admin Console and `forceLoginOrgUUID`**

The Enterprise Admin Console can deliver Claude Desktop configuration to an organization's computers. Where it does, those computers need Claude Desktop v2.37337.0 or later before `forceLoginOrgUUID` is deployed in the Claude Desktop policy. That key restricts which claude.ai organizations can sign in to the app. On earlier versions, setting it makes Claude Desktop ignore the configuration that the Enterprise Admin Console delivers.